**Q: Does keeping one very long chat going in Claude Cowork eat more of my usage limit? It seems like it might.**

Yes, it may. To stay caught up, Claude reads the whole conversation again with every new message you send, so a long conversation in Claude Cowork may use more of your usage. Anthropic's recommendation is to start new tasks in a fresh conversation.

Scheduled tasks, the recurring jobs that Claude runs on a schedule, count toward the usage limit as well. Anthropic suggests checking your scheduled tasks occasionally and turning off any that you no longer need.